Change management and cross-functional collaboration are two dimensions of Anthropic's Life Sciences AI Adoption Index, a self-assessment completed before first pilots. Change management scores 1–2 when initiatives stall due to scientific skepticism or IT friction, 3–4 when adoption is mixed and scientists use AI tools inconsistently, and 5–6 when change management is proven and trust is high among researchers and compliance teams. Collaboration scores 1–2 when R&D, regulatory and manufacturing operate in silos, 3–4 with regular cross-functional meetings and emerging shared goals, and 5–6 with integrated teams across discovery, clinical, CMC and regulatory affairs.